**Freeing space in a long session without overlooking the cache**

Long Claude API sessions in which Claude reasons face a trade-off. The reasoning takes up room in the context window, so removing old reasoning is tempting. Removal has a price when prompt caching is on: Claude loses that reasoning, and cache misses begin at the first block removed. The reasoning feature is called thinking, and the removal tool is thinking block clearing. Cache matching also depends on leaving the thinking settings unchanged between requests.